A team that has just produced a new version of its agent may want some new sessions to try it while the rest stay on the previous one. In Claude Managed Agents (beta), identifying the agent by its ID string won't achieve that, since the string form creates each session with the latest version. The team instead names the desired version in each session create request, which lets it stage the rollout independently. The form for this is the pinned-version object: `type` equal to `"agent"`, plus `id` and `version`.